**How do I find out how much room my MCP App has inside Claude?**

Read `hostContext.containerDimensions` in the view's script and pick your layout from it. The field gives the size, in pixels, of the container that holds the view, which is one rendered instance of your app's UI. Its contents vary by display mode. In `fullscreen` mode it has `width` and `height`, once Claude has measured the container. In `inline` mode, in the conversation, it has `width` and `maxHeight`.

This TypeScript uses `app`, the view's `App` instance from `@modelcontextprotocol/ext-apps`, and applies a compact layout below 600 pixels:

```ts
const size = app.getHostContext()?.containerDimensions;
document.body.classList.toggle("compact", !!size && "width" in size && size.width < 600);
```